How would you notice, early enough to avoid losing data, that Anthropic's writes have stopped? For Amazon S3 customer-owned storage in the Enterprise Frontier Safeguards (EFS) beta, the bucket's status alone isn't enough, and a failure email isn't something to wait for. Send requests and check whether fresh objects show up under `slab/` or `safeguards-data/slab/`. Allow for a recent change as well. When a workspace was pointed at the storage destination only a few hours ago, empty prefixes might mean that the selection hasn't taken effect.